Keiko runs operations at a marketing agency on the Claude Team plan. The members list shows **Admin** beside her name, so she agreed to tidy up the plugins that the copywriters use in claude.ai and Cowork. After ten minutes in the settings she still can't reach the controls, and she suspects a bug.

Her role is the explanation. On Claude Team and Enterprise plans, Owners and Primary Owners manage the organization's plugins in **Organization settings**, and the role labeled **Admin** in the members list doesn't include these plugin settings. At Keiko's agency, an Owner or the Primary Owner needs to open **Organization settings > Plugins & skills** and make the changes. Enterprise has one more path, which her Team plan lacks: members whose custom role includes viewing or managing the organization's libraries can open these settings too.